**Unchanged retries of a refused Claude API request**

An unchanged retry, meaning the same request sent to the same model after `stop_reason: "refusal"`, usually brings another refusal from the Claude API. Appending new turns tends to end the same way while the declined turn remains in the conversation history. Retries should be budgeted for each request, because one user turn may account for several refusals, as when an agent and its subagents are each declined.